Lucía's analysts run large survey analyses through a Model Context Protocol (MCP) server. They ask to see the early tables while the rest is still processing, and she hopes that the protocol's way of tracking long jobs delivers partial output.

In SEP-1686, the proposal created 2025-10-20 that introduced MCP tasks, it did not: the task model returns results only upon completion. Intermediate results were listed as a possible future extension. The examples were streaming analysis results as they become available, reporting completed phases of multi-step operations, and providing preview data while full processing continues. The extension would have servers send multiple result notifications or response messages tied to the same task ID.

Under that design, Lucía's client gets the output once the task finishes. SEP-1686 records the experimental `2025-11-25` feature, so she should check the current MCP specification for later changes.